Examples and Error Handling are the last two parts of the sample `search_users` docstring in the Python MCP server guide of Anthropic's mcp-builder skill. Examples pairs natural-language requests with parameter values and names sibling tools for cases that do not fit:

```
Examples:
    - Use when: "Find all marketing team members" -> params with query="team:marketing"
    - Use when: "Search for John's account" -> params with query="john"
    - Don't use when: You need to create a user (use example_create_user instead)
    - Don't use when: You have a user ID and need full details (use example_get_user instead)
```

Error Handling notes that the Pydantic model deals with input validation errors. It also lists the messages for rate limiting (429), an invalid API key (401) and no results.